**Code review: a Kubernetes script that applies settings to self-hosted Claude Managed Agents**

The submitted script changes into a freshly downloaded, newer release archive and runs one command:

```bash
helm upgrade cma-server kubernetes/server/chart --namespace cma-server --wait
```

**Editing location: correct.** The author changed `server.config` in the team's values file. On Kubernetes, that value of the server Helm chart is the server's settings file.

**Wrong archive.** A settings change must be run from the top directory of the archive for the release that is installed. The chart deploys the image of its own release unless the values set `image.tag` or `image.reference`, and this team's values set neither. Run from the newer archive, the command can upgrade both the servers and the database, skipping the backup that a proper upgrade requires.

**Missing values.** The command passes no values files and no `--set` values. Helm can discard whichever ones are left off, so the command has to carry all of those that the running servers use today.

**No restart and no check.** Two commands must follow the `helm upgrade`:

```bash
kubectl -n cma-server rollout restart deployment -l anthropic.com/role=server
kubectl -n cma-server rollout status deployment -l anthropic.com/role=server --timeout=5m
```

The first restarts the servers, and the second reports whether the new ones started. A failure at this point needs immediate attention even if traffic still flows. The old servers are holding the previous settings, and they hold them only until their next restart.

Verdict: changes requested on the archive, the values and the rollout steps.